**Q: I'm new to MCP contributions. What's the point of taking a proposal through a Working Group first, and how would I see where it stands afterward?**

Core Maintainers have limited review capacity, and SEP-3398, the Model Context Protocol release-cycle proposal accepted 2026-10-14, uses Working Group review to spend that capacity well. A Working Group brings domain feedback and prototypes into a SEP (an MCP proposal) before it takes up Core Maintainer agenda time. For visibility, the process relies on a public SEP review queue, which shows priorities and deferrals. Setting up that queue at voting.modelcontextprotocol.io/p/seps is among the tasks required before SEP-3398 reaches Final status.